**Q: I confirmed that my MCP server's hostname resolves to a private address, which is why claude.ai won't connect to it. I'm new to hosting. What are my options for fixing that?**

Give the server an endpoint that is publicly routable. Connectors on claude.ai run on Anthropic's infrastructure and reach your MCP server over the public internet, so an address that only works inside your network will keep producing "Couldn't reach the MCP server." Three common ways to expose it:

- run it on a cloud host that has a public IP
- place a public reverse proxy in front of it
- open a tunnel, which is the approach for testing a local server

Afterward, run `dig +short` on the hostname from outside your network and confirm that all returned addresses are globally routable.